**Reading the steps inside a Managed Agents turn**

Model calls made during a Managed Agents turn appear in OpenTelemetry as `anthropic.model_request` spans, and every compaction finished within it appears as `anthropic.compaction`. Tools that the Claude API runs get tool spans, apart from certain excepted cases, and MCP client spans show up too, though not the ones for tool calls. Each iteration of an outcome evaluation that the turn begins yields `anthropic.session.outcome_evaluation`. Turns on other threads, started by the turn or its reply, are nested as well. All of these are children of the turn's `anthropic.session.turn` span.